**MCP servers that remain after local servers are restricted in Claude Desktop on 3P**

Some MCP servers survive a restriction on local servers in Claude Desktop on third-party (3P). The `managedMcpServers` entries remain, as do servers of plugins in the organization plugins directory (local ones included, `.mcpb` and `.dxt` files excluded) and remote servers bundled by other installed plugins. Code sessions also keep remote servers from users' Claude Code configuration and, from 20.24353.0, local servers of required or automatically installed plugins from `allowedPluginMarketplaces`. This describes `isLocalDevMcpEnabled` at `false` with `isDesktopExtensionEnabled` unset. An explicit `false` for the second key also stops those required or automatically installed plugins' local servers.